A core facility manager wants to recommend AI training to her staff and needs an outline she can put in the lab meeting agenda. She has heard of AI Fluency for Scientists (beta) on Claude Academy and wants to see how it is laid out.

The course runs in six sections, in this order:

1. Lay the groundwork
2. Give AI the context and goals it needs
3. Build good habits for working with AI
4. Learn to work agentically
5. Find the edge of Claude's evolving capabilities
6. Set benchmarks for the progress that matters to you

The sequence moves from planning how to collaborate with an AI, through context and habits, to handing over workflows and measuring new models. She can list these six titles on the agenda and note that the program is still in beta.